A catering-proposal tool keeps several small tags on each caterer, and a developer assumed that sending one tag would wipe the others, the way sending a new name wipes the old one. On a Claude Platform user profile, the record for one end customer, the two behave differently under `POST /v1/user_profiles/{id}`.

`name`, `access_type` and every field sent within `external_user_details` replace what was stored. `metadata` merges per key: a key in the request overwrites its stored value, an empty string deletes that key, and keys not mentioned stay untouched. This Python call changes one tag and removes another:

```python
client = anthropic.Anthropic()

profile = client.user_profiles.update(
    profile_id,
    metadata={"plan": "pro", "spring_promo": ""},
)
```

All remaining tags survive. The deletion option belongs to `metadata`; an `external_user_details` value can't be cleared, and `null` there returns a `400`.